**Rolling back a change to a Claude Code group's settings**

Suppose an Owner on an Enterprise plan edits the server-managed Claude Code settings for one group and wants the previous settings back. A rollback reaches the members who receive that configuration within about an hour, though keys that apply only at the next launch wait until Claude Code starts again. The older settings are saved as the configuration's newest version. A rollback of the catch-all configuration, which covers members who match no group configuration, behaves the same way. After picking the earlier version in the claude.ai version menu, the admin triggers all this by clicking **Restore this version**.